**For a weekly report I call the Claude Managed Agents session list once and treat the response as everything. A reviewer flagged that. Are they right?**

They are. ListSessions (`GET /v1/sessions`) is paginated, so one response may hold only part of your sessions, and the report has to go through the pages. The same applies if you pull a session's history with ListEvents (`GET /v1/sessions/{session_id}/events`), which is paginated too.

When you already know the ID and want one session's details, call GetSession (`GET /v1/sessions/{session_id}`). The Python and TypeScript equivalents are `client.beta.sessions.list`, `client.beta.sessions.events.list` and `client.beta.sessions.retrieve`. These are beta endpoints that need `anthropic-beta: managed-agents-2026-04-01`, a header the SDK supplies on those calls.